A company that wants Claude to answer questions from its own database or data warehouse needs Claude to have query access and enough context for the answers to be right. One plugin in the Claude marketplace makes that its stated purpose, claiming to let Claude run such queries with all the context needed for correct results. The plugin is Blaze SQL, and its listing also spells the name BlazeSQL.